An organization that wants agentic coding to spread successfully can move through three steps in order. It begins with power users, then holds a hackathon as the launch, and afterwards grows adoption through internal expertise. According to Anthropic, the rollouts that succeed most expand deliberately in this way, so that skill and enthusiasm build up organically. This three-step sequence comes from Chapter 03 of Anthropic's guide "Scaling agentic coding across your organization."